Before a Go program can download a file that Claude produced with the Claude API's code execution tool, it needs that file's id. The ids sit inside the tool result blocks of the response. Whether the Anthropic Go SDK yields a `BashCodeExecutionToolResultBlock` (with type `"bash_code_execution_result"`) or a `CodeExecutionToolResultBlock`, the inner loop is identical: range over `b.Content.Content` and take `output.FileID`.

```go
// b is either kind of result block
for _, output := range b.Content.Content {
    fileIDs = append(fileIDs, output.FileID)
}
```